**Q: Surely a stdio MCP process equals one conversation, so state held in the process is safe. Why am I being told to move away from it?**

That assumption is the problem. SEP-2567 (created 2026-03-11), the Model Context Protocol proposal that removes sessions, discourages process-lifetime state because its scope is undefined. The host decides what a process corresponds to: one conversation, one application launch, or something else. As the server author, you cannot count on any of these.

Portability is the second reason. Over HTTP there is no process per client, so a server that depends on process lifetime cannot offer equivalent behavior there. The SEP says to migrate to explicit state handles, which are server-minted IDs that the model carries between tool calls.